**Remote sessions in Anthropic's Compliance API**

Anthropic's Compliance API uses the term *remote session* for a Cowork session that runs in an Anthropic-managed cloud environment. Two things define the category: the session is a Cowork session, and the cloud environment that it runs in is managed by Anthropic.

One endpoint lists these sessions:

```
GET /v1/compliance/apps/sessions/remote
```

The reach of the list is set by the key that makes the request. The endpoint returns remote sessions across the organizations that the key may read, so a key that may read several organizations gets a list that spans them.

A session in this list is described by an object named `RemoteListResponse`. Although the name includes the word "list", the object holds the metadata for one remote session. It turns up in two places in the API. The first is the response of the list endpoint shown above. The second is the `session` field of the response from the messages endpoint, the separate endpoint that returns what was said and done in a session.

`RemoteListResponse` is limited to session attributes and has no transcript content in it. Listing remote sessions therefore yields descriptions of sessions and none of the conversation inside them. To retrieve a session's transcript, a caller uses the messages endpoint.